`thinking: {"type": "disabled"}` carries an effort condition on Claude Opus 5 and Claude Haiku 5.5 in the Messages API. Effort, set at `output_config.effort`, controls how much work goes into the whole response.

| Effort | Result of `"disabled"` |
| --- | --- |
| `low`, `medium`, `high` | Thinking is off |
| `xhigh`, `max` | 400 error |

With no `thinking` field, these two models use adaptive thinking, in which Claude determines whether and how much to think. Neither supports extended thinking: `"enabled"` gets a 400 error.